Webinar announcements reach an events newsletter in every style: "next Thursday", "about ninety minutes", a link buried in a sentence. The developer wrote regexes to normalize what Claude extracts, and they keep missing cases.

String formats in structured outputs cover this. The Claude API feature makes replies follow a JSON schema and supports ten formats. Four concern time: `date-time`, `date`, `time` and `duration`. The other six are `email`, `hostname`, `uri`, `ipv4`, `ipv6` and `uuid`.

```json
{
  "type": "object",
  "properties": {
    "starts": { "type": "string", "format": "date-time" },
    "length": { "type": "string", "format": "duration" },
    "signup": { "type": "string", "format": "uri" },
    "host": { "type": "string", "format": "email" }
  },
  "required": ["starts", "length", "signup", "host"],
  "additionalProperties": false
}
```

These formats are equally available to tools marked `strict: true`. On Claude 5.5 and earlier models, a few of the schema rules and limits are not the same.